**Annotated Snippet: A Pre-Send Guard for Claude Managed Agents Events (Python)**

Before a client sends an event to a Claude Managed Agents session, it can check whether the session should accept it. This Python helper is application code. It takes the status, the stop reason and the event type as plain strings.

```python
SETTLE = {
    "user.tool_confirmation",
    "user.tool_result",
    "user.custom_tool_result",
    "user.interrupt",
}

def should_send(status, stop_reason, event_type, async_tools=False):
    if status not in ("running", "idle"):
        return False
    if stop_reason in ("requires_action", "budget_reached"):
        if event_type in SETTLE:
            return True
        return (async_tools
                and stop_reason == "requires_action"
                and event_type == "user.message")
    return True
```

**`SETTLE`.** These four are the settle events. Each resolves work that is already in progress, and none starts new work.

**The status check.** Events can be sent while a session is `running` or `idle`. Sending during `running` is fine, because messages are queued and handled in order.

**The restricted branch.** A session waiting on the client (`requires_action`) or paused at its budget (`budget_reached`) takes settle events only.

**The async clause.** With async tools, a session waiting on the client usually accepts a `user.message` too. "Usually" is not a guarantee, so a `True` from this clause is a best guess. The exception concerns waiting on the client, which is why the clause excludes `budget_reached`.

**What `False` does not reveal.** A `terminated` session is irreversibly unusable, but it may have ended through completion or through an unrecoverable error. Fetch the session to distinguish them, and read the stream for `session.error` events, because errors are reported there and not in the status.